When Users on a Team or Enterprise plan submit data to Claude, Anthropic works with that data only according to the customer organization's instructions and for the purpose of delivering the Claude service. It acts for the customer, in line with the agreement between the two parties, and the organization keeps control over its Users' data. A party that handles data on someone else's behalf in this way is called a "Processor," and that is the role Anthropic takes for Claude for Work.